**I'm new to Claude Tag. Does it matter whether I ask Claude something in a channel or message it directly? I'd like help involving my calendar.**

It matters in two ways: who sees the answer and which tools are available. In a channel you're working in the open, and everyone in that channel reads whatever Claude posts. In your DM (direct message) with Claude you're working privately, and only you see what Claude sends.

The DM is also where Claude can use the tools you've connected to your own account, like your calendar, email, or docs. For a calendar request, connect the calendar to your account and ask in your DM.